Kwame runs operations for a small marketing agency and wants to give one Claude Tag setup an additional Plugin without losing the two it has.

The setup is a Bundle, and Anthropic's beta organization API exposes its Plugins at one path:

```
GET /v1/organizations/claude_tag/bundles/{bundle_id}/plugins
POST /v1/organizations/claude_tag/bundles/{bundle_id}/plugins
```

GET returns the identifiers of the Plugins the Bundle holds, and POST replaces them. Because `plugin_ids` replaces the whole list, Kwame reads the current identifiers first and sends all three. Sending only the new one would drop the other two. Null or an empty list clears the list, and leaving `plugin_ids` out changes nothing. Each Plugin the update adds must be available to the organization, but one the Bundle already holds can always be kept.